Nesting roughly doubles the token weight of a sample tool input in the Claude API: a sample with a few flat values costs about 100 input tokens, while a sample with nested objects costs about 200. Two nested samples therefore add about 400 input tokens, and two flat ones about 200. These figures apply to every entry in `input_examples`, the optional array of example inputs on a tool definition.